**Post-baseline pricing of a latency search**

Post-baseline pricing replaces estimates with measurements in a measured Claude API latency search. The baseline, the current setup, is priced from its measured cost per request. Each other configuration of model, effort and thinking is priced from a check that the API accepts it: about twenty requests spread over the task types, read only for acceptance, tokens and seconds. The plan says which limit binds, dollars or minutes, and is re-priced from what each stage cost.